**Q: We already print a startup warning for one risky pair of settings. Am I right that Claude Security's configuration audit leaves that pair out of its findings, even though the effect is serious?**

You're right. The Configuration Interaction Audit in the Claude Security plugin for Claude Code does not count a combination as a finding when the developer anticipated its joint effect, whatever that effect is. Three things show anticipation: configuration validation rejects the combination, the program warns about it at startup, or the documentation describes the joint effect. In any of those cases Claude is told to record the combination as known and move on. Known combinations prove the audit's coverage, but they do not appear among the findings.